"Remove other organizations' keys" is the deletion step in the migration of Claude API calls out of `limited` cloud sandboxes in Claude Managed Agents (beta). It goes through the files, repositories, agent prompts, deployments, and vault credentials searched at the start and removes every API key that another organization owns. Keys owned by the session's organization, the one that runs the session, fall outside its scope. They remain where they were found until a separate job moves their remaining calls out of the sandbox and removes them.